Validate the tab identifier Claude sends before confirming a switch or a close in the Claude API's browser use tool (`browser_toolset_20260801`). Reject it with an error result, and no `browser_state` block, if it is empty, exceeds 4,096 characters, or includes a control character such as a newline or a Unicode line or paragraph separator. The check matters because the API echoes `input.tab_id` into its message. A valid call with `tab-2` yields `Switched to tab tab-2` from `switch_tab` or `Closed tab tab-2` from `close_tab`.